**Q: Does archiving an agent kill whatever it's in the middle of? Claude Managed Agents, sessions mid-task.**

No. Sessions that already use the agent when you call `POST /v1/agents/{id}/archive` continue to run. A session is the stateful interaction that references an agent, and existing ones aren't ended by the archive.

What changes is everything afterward. The agent object becomes read-only, and new sessions cannot reference it. So the work in progress carries on, but a scheduler or backend that later tries to start another session with that agent ID can't do so.

The archive is also permanent: there is no unarchive to bring the agent back. Point your session-creating code at another agent before you archive, and don't archive a production agent as routine cleanup.